**Q: The SignalWire plugin for Claude only handles SWML call flows, right? No SDK or API help?**

No, its scope is wider than that. SWML call flows are one of the areas that the SignalWire plugin in the Claude marketplace covers, but its listing names several more: REST APIs, the Server and Browser SDKs, SWAIG functions, and debugging. Both SDKs are included, the Server one and the Browser one, so API and SDK work is within its stated coverage. These topics all serve the plugin's purpose of building SignalWire voice, messaging, video, and AI agent applications.